**Q: I'm new to all this. I submitted a plugin to the Claude plugin directory and I think the security check flagged something, but where do I actually see what it found?**

Open the developer portal at claude.ai/directory/manage, go to your plugin's page, and look at the **Versions** tab. Findings from the security scan, the automated check for undisclosed behavior that runs after you submit, are reported there.

The tab shows one of two things. It may give the general status **Didn’t pass the security scan**, or it may name the category of the finding, for example **Sends data to an undisclosed destination**. A first submission that fails the scan is rejected, a later version that fails can't go live, and a flagged new version can be held for a reviewer.